Hana maintains a small in-house HTTP client for a publishing company. Each route gets a definition that says which headers it accepts and whether they are mandatory. She is adding the route that lists what a Claude Tag Bundle contains and has to fill in that definition.

The route is the Claude API's beta Get Bundle Plugins endpoint, `GET /v1/organizations/claude_tag/bundles/{bundle_id}/plugins`, which returns the identifiers of the Plugins in a Bundle. It accepts two headers that are both marked optional: `anthropic-version`, a string, and `anthropic-beta`, an array of AnthropicBeta values. Hana should model the first as a single string and the second as a list. The reference request sends both, alongside the API key:

```
anthropic-version: 2026-10-21
anthropic-beta: experimental-claude-tag-2026-10-21
Authorization: Bearer $ANTHROPIC_API_KEY
```